A wedding-seating planner has Claude Sonnet 5.5 arrange two hundred guests around family feuds and table sizes. The developer set it up to answer without reasoning first, then turned the work dial to its top setting for the biggest events. Those requests now fail outright.

The Claude API limits effort, the level set in `output_config.effort`, whenever thinking is off. Claude Opus 5, Claude Sonnet 5.5, and Claude Haiku 5.5 all return a 400 `invalid_request_error` for `xhigh` or `max` effort in that state. On Claude Sonnet 5.5, thinking off means `"between_tools"`; the other two models take `"disabled"`.

One fix keeps thinking off and drops effort to `high` or below:

```json
{
  "model": "claude-sonnet-5-5",
  "thinking": {"type": "between_tools"},
  "output_config": {"effort": "high"}
}
```

The other keeps the higher effort and switches to adaptive thinking, by leaving out `thinking` or sending `{"type": "adaptive"}`.